An agent lists its MCP servers in `mcp_servers`, and a vault credential has to be paired with the right one. The API makes that pairing from a single piece of information, the URL, and looks at nothing else. If you manage both with the beta Anthropic Terraform provider, repeat the agent entry's URL on the `anthropic_beta_vault_credential` resource, in its `mcp_server_url` argument.